**Catching what the original run explained away**

The Claude Code run that wrote a piece of code can reason its way past a problem and settle on a justification for leaving it. Finding such problems takes a reviewer that is not invested in the chosen design and did not take part in building it. For work done without supervision, that independent reviewer is a newly opened session or a sub-agent asked to examine the changed code.